**Showing that a skill beats the baseline**

Token use falling from 12,000 to 6,000, failed API calls going from 3 to 0, and 15 back-and-forth messages giving way to only 2 clarifying questions: these illustrative numbers show how an author might demonstrate that a Claude skill improves on working without it. The same example also tracks whether the user must supply instructions each time or the workflow runs automatically. Anthropic's Complete Guide to Building Skills for Claude names this kind of test performance comparison and draws its metrics from the step called Define Success Criteria.